The `skill-creator` skill in anthropics/claude-plugins-official states, without naming a model version, that "currently Claude has a tendency to 'undertrigger' skills", meaning it does not use them when they would be useful. To counter this, it asks for skill descriptions that are a little bit "pushy". Its illustrative example takes a description of how to build a simple fast dashboard and appends an instruction to use the skill whenever the user mentions dashboards, data visualization or internal metrics, or wants to display company data, even without explicitly asking for a "dashboard."